**What the Google credentials file check allows**

The Google credentials file check runs in Claude Desktop 18.57950.2 and later, on 3P with Google Cloud's Agent Platform (formerly Vertex AI), before the app uses a file. It accepts the files that Google's own tools write. The address in `credential_source.url` can belong to the organization's identity provider, although `token_url` and `service_account_impersonation_url` outside Google's services are refused. On macOS and Linux, a file that only root can change, in folders that only root can write, isn't checked.